**Q: My Claude Code plugin delegates work to subagents. Am I right that SubagentStop is basically the Stop hook, only for subagents?**

Yes. The hook-development skill in Anthropic's plugin-dev toolkit describes SubagentStop as similar to Stop, but for subagents. A hook is automation that Claude Code executes in response to an event. The Stop event fires when the main agent considers stopping. SubagentStop fires when a subagent considers stopping, and its purpose is to ensure that the subagent completed its task.

The two events have other things in common. Both receive a `reason` field in their JSON input, and both are among the events that support prompt-based hooks, which use LLM-driven decision making in place of a bash script.